**Managed-only rules now reach the sandbox**

Ingrid administers Claude Code for a design-tools company and has `allowManagedPermissionRulesOnly` turned on. After an update, developers reported that sandboxed commands couldn't reach a package site or write to a cache folder, and an HTTP hook was affected too.

Claude Code 2.1.359 (January 5, 2027) made a breaking change: `allowManagedPermissionRulesOnly` now covers the sandbox as well, HTTP hooks included.

Two sandbox settings grant the access that her developers need:

- `sandbox.network.allowedDomains` is where sites are allowed.
- `sandbox.filesystem.allowWrite` is where folders are allowed.

Ingrid adds the package site to `sandbox.network.allowedDomains` and the cache folder to `sandbox.filesystem.allowWrite`.